**OpenTelemetry spans from the Claude API and the Anthropic SDK**

A span is OpenTelemetry's record of one step of work. Applications built on Claude can get spans from two emitters. The Anthropic SDK produces SDK spans, and the Claude API produces API spans. This support is stable on the Claude API, Amazon Bedrock (including bedrock-runtime), Claude Platform on AWS, Claude Models on Google Cloud (both Anthropic managed and Google managed), and Microsoft Foundry.

The two emitters identify themselves differently. API spans report `claude-platform` as their `service.name`, and their instrumentation scope is `com.anthropic.claude-platform`. SDK spans keep the `service.name` of the application. Their scope is `com.anthropic.sdk.<language>` or `com.anthropic.sdk.cli`, with `.<platform>` appended on a cloud platform's client, and it carries the package's version.

Span kind also differs. The SDK marks the span for a request as `CLIENT` and its other spans as `INTERNAL`. The API marks the span for a request as `SERVER`, an MCP client span as `CLIENT`, and its remaining spans as `INTERNAL`.

A span for a request takes its name from the API method that was called. The name starts with `anthropic.` and continues with the method's path in the API reference, with dots in place of slashes and with `beta` removed. The SDK method `client.beta.sessions.events.send()`, written `client.beta().sessions().events().send()` in Java and `client.beta.sessions.events.send_()` in Ruby, produces spans called `anthropic.sessions.events.send`.

Tool spans follow another pattern: a fixed name, then a space, then the name of the tool. A span for the bash tool is `anthropic.tool_use bash`.